Samir is writing a thin HTTP wrapper for his insurance firm's admin tooling. For the function that takes an automated account out of a workspace, he has to decide which request headers to mark as mandatory.

The Claude API's Delete Service Account Workspace Member endpoint (`DELETE /v1/organizations/workspaces/{workspace_id}/service_accounts/{service_account_id}`) accepts two optional headers. `anthropic-version` is a string, and `anthropic-beta` is an array of AnthropicBeta values. Samir can model both as optional arguments, with a string type for the first and a list type for the second. A version header looks like this:

```
anthropic-version: 2026-10-21
```

Authentication is a separate matter and is not optional. The request must carry an OAuth access token with the `org:admin` scope, and Admin API keys are not accepted.